`--nested-model-allow <models>` lists the comma-separated model IDs that the Claude Code self-hosted runner forwards calls to under `--nested-model-access`, the v2.1.327+ option that lets session commands run `claude -p`. It is required with that option, is repeatable, and pairs with `SELF_HOSTED_RUNNER_NESTED_MODEL_ALLOW`. An ID ending in `*` matches a prefix. The runner checks each call's model against this list, not against the host's `availableModels` setting. Self-hosted environments are in public beta on Team and Enterprise plans.

```bash
--nested-model-access --nested-model-allow "<model-id>,<prefix>*"
```